A construction estimating tool on Claude Sonnet 5.6 asks for quantities and fills a spreadsheet cell with the reply. Its questions end in "Number only," and the app adds a rounding rule straight afterwards as a separate app-level instruction. Some totals come back wrong.

That separate instruction is a mid-conversation system message, a `role: "system"` entry inside `messages[]` in the Claude API. On Claude Sonnet 5.6, placing one right after a question that asks only for a calculation's result can make the model skip thinking and get the answer wrong.

For this case the text belongs in the user message itself, ahead of the question:

```json
"messages": [
  {"role": "user", "content": "Round up to whole boxes. How many boxes of 12 tiles cover 250 tiles? Number only."}
]
```

The rule now comes first, the question second, and no `role: "system"` entry follows the question.